**Q: Claude Mythos 5 model string. Same on every cloud?**

Almost, with Amazon Bedrock as the single exception. Four platforms use the plain ID, and Bedrock adds an `anthropic.` prefix:

| Platform | ID for Claude Mythos 5 |
| :-- | :-- |
| Amazon Bedrock | `anthropic.claude-mythos-5` |
| Claude API | `claude-mythos-5` |
| Microsoft Foundry | `claude-mythos-5` |
| Claude Models on Google Cloud (Anthropic managed) | `claude-mythos-5` |
| Claude Models on Google Cloud (Google managed) | `claude-mythos-5` |

If your code targets several platforms, only the Bedrock path needs a different value. Both Google Cloud offerings share one string. Keep in mind that Claude Mythos 5 is open only to organizations verified through Anthropic's verification programs.